**Q: How can Claude Code claim to list what a mod does before I install it? Couldn't the code read files or hit the network some other way?**

No, a mod's hooks (the event handlers in its plugin) have one route to the outside: the mods API. Drawing, adding a command, calling a model, reading a file, starting a process, and making a network request all require a call to that API. Since no other path exists, Claude Code can list those requests without running the mod.

Get the plugin's files, then run:

```bash
claude plugin validate ./some-mod
```

The `hooks:` and `calls:` lines show the events the mod handles and what it asks Claude Code to do. Mods aren't sandboxed and run with your permissions, so install them only from authors and marketplaces you trust.